While sketching a systems diagram for a publishing house, a solutions architect draws the AI model inside the box labelled with the company's own Azure environment. A colleague asks whether it really belongs there.

It doesn't. The publisher uses Claude Desktop on third-party (3P), which routes inference to a provider the organization configures, and that provider is Microsoft Foundry. Foundry's two hosting options for Claude models place inference differently, and neither places it in the customer's tenant:

- **Hosted on Azure:** inference runs in an Anthropic-operated service on Azure infrastructure, not in the publisher's Azure tenant.
- **Hosted on Anthropic:** prompts and completions are sent to Anthropic's own infrastructure for inference.

The architect looks up which option was chosen when the model deployment was configured in Microsoft Foundry. She then draws the model outside the tenant box, either on Azure infrastructure or on Anthropic's infrastructure.